**Q: Four MCP server types is a lot to weigh up. My rule of thumb has been stdio for anything local and SSE for hosted services that log in with OAuth. Does that match the plugin-dev advice?**

It does. The mcp-integration skill in the plugin-dev plugin for Claude Code ends on this guidance: "Focus on stdio for custom/local servers, SSE for hosted services with OAuth." A stdio server is a Model Context Protocol (MCP) server that Claude Code runs as a local child process, while SSE (Server-Sent Events) connects to a hosted server by URL. The skill's other two types, HTTP and ws, stay available, and its quick reference matches them to API backends with token auth and to real-time streaming respectively.